**Can I delete a Claude Enterprise user by passing their email address straight to the delete endpoint?**

The Admin API's delete path takes a user ID, so offboarding is a lookup followed by a removal. First resolve the email (Python SDK, `read:members` scope):

```python
client = anthropic.Anthropic()

users = client.organization.users.list(email="departing@example.com")

for user in users:
    print(f"{user.id}: {user.email} ({user.role})")
```

Then send `DELETE /v1/organizations/users/{user_id}` with the `id` you got, which requires `write:members`. If the member held a seat, it goes back to the pool.

Plan for the empty result too. Someone who was invited but never joined isn't a member, so the lookup finds nothing. In that case list the organization's invites, find their `pending` invite and withdraw it.